To time every outgoing Claude request, an elevator-maintenance dispatcher plugs its own networking pieces into the client: a custom transport and a hook that fires on each response. Both were built with `httpx`. In the `anthropic` Python SDK 1.x, the HTTP layer moved to `httpx2`, the maintained fork of `httpx`, so those pieces now come from the wrong package.

The rule covers both directions. Any `httpx` object passed to the SDK or received from it must be the `httpx2` version, including custom transports, auth flows and event hooks. The type names `Transport`, `AsyncTransport` and `ProxiesTypes` also give way to their `httpx2` names. Uses of `httpx` unrelated to the SDK, such as the dispatcher's calls to a parts supplier, can stay. An application can alternatively call `httpx2.alias_httpx()` at the top of its entry point, which is the project owner's decision.